Kenji wrote a small Node script, `server.js`, that acts as an MCP (Model Context Protocol) server for his company's deployment API, and he ships it inside a Claude Code plugin. His draft configuration points at the script with a full path from his own laptop, which would mean nothing on a colleague's machine.

The plugin manifest, `.claude-plugin/plugin.json`, can define the server inline under `mcpServers` and refer to a file in the plugin through the `${CLAUDE_PLUGIN_ROOT}` variable:

```json
{
  "name": "deploy-tools",
  "mcpServers": {
    "deploy-api": {
      "command": "node",
      "args": ["${CLAUDE_PLUGIN_ROOT}/server.js"]
    }
  }
}
```

The key `deploy-api` names the server, `command` is `node`, and `args` holds the path to the script at the plugin root. Kenji can then run `claude plugin validate` against the plugin directory; from Claude Code v2.1.281 on, it checks inline MCP entries like this one.